**Late results when converting async calls to ordinary calls**

A late result is a `tool_result` block that follows an earlier result of the same tool call in the Claude Messages API. When you turn async calls into ordinary calls, each call keeps one final result, so its late results are removed from `messages`. Any `user` message left empty by the removal is dropped as well. If `messages` then end with a response from Claude, add a `user` message after that response.